**What `⏸ Pending approval` means in Claude Code's MCP output**

Seeing `⏸ Pending approval` next to an MCP server in Claude Code indicates a server from `.mcp.json` that has not been approved. The label appeared on May 28, 2026, in version 2.1.154, replacing earlier behavior in which piping the output led to automatic approval and a connection. The two commands that started showing it were `claude mcp get` and `claude mcp list`.

```bash
claude mcp list
```